Before putting figures from Anthropic's AI Fluency Index into a board presentation, a nonprofit director wants to know whether one unusual day could have produced them. The report, published in February 2026, calculated its behavioral indicators, the observable signs of skilled collaboration with Claude, across a one-week sample of Claude.ai conversations from January 20–26, 2026. Within that week the rates held stable from day to day, and most behaviors varied by only 1–5 percentage points. The director can tell the board that the results were steady across the days sampled. The date range should stay attached to the figures, because data from a single week cannot capture seasonal or longitudinal effects, and the sample is a baseline for these Claude.ai users, not a universal benchmark.